A bootstrap server delivers configuration to Claude Desktop, and an available bootstrap response replaces the registry values of `sshClientPath` and `sshTransport`, even when it leaves those keys out. An organization that names an OpenSSH client for SSH remote sessions, such as the one in Git for Windows, must therefore have its bootstrap server return both settings to Windows devices. A response that omits `sshClientPath`, the setting that holds the client's path, cancels the choice of client.